A community orchestra's administrator uses an agent on the Claude API for emails and schedules. A few times per season it also lays out a concert program, which follows long house rules on composer dates, movement titles and the order of soloists. The developer keeps those rules in the system prompt, where they occupy context even for a one-line rehearsal reminder.

Skills are made for task-specific instructions that Claude should load only when relevant. A skill is a folder containing a file named `SKILL.md`, so the program rules move into one such folder. By default, only the skill's description sits in context. When the administrator asks for the spring program, the task calls for the skill and Claude reads the full file. For rehearsal reminders, the description is all that the skill adds.